A marketing manager named Olivia wants to chat with her company's agents from her browser. A developer sent her an address and a token, but her settings show only a curated directory with no field for an address.

The address belongs to a deployed copy of Anthropic's MCP server quickstart for Claude Managed Agents (`managed-agents/mcp-server-typescript`). It connects through claude.ai → Settings → Connectors → Add custom connector, with the name `Managed Agents`, the URL `https://<your-deploy>/mcp`, and Bearer token authentication using the `MANAGED_AGENTS_MCP_TOKEN` value.

According to the quickstart, adding a connector by URL in Team and Enterprise organizations is typically org-admin only, which explains what Olivia sees. An admin adds the URL and token once in org settings, and the connector then appears in every member's connector list to enable. Olivia then opens a new chat and enables it.